Trading a client ID and secret for an access token lets a Rust application send its own tokens through the beta Anthropic Rust SDK. Add `anyhow` and `oauth2` with `cargo add anyhow oauth2`, and give the token request an HTTP client that refuses redirects, so the secret stays with the intended address:

```rust
let http = reqwest::Client::builder()
    .redirect(redirect::Policy::none())
    .build()?;
let request = oauth.exchange_client_credentials();
let token = request.request_async(&http).await?;
```

Here `oauth` is the client made with `BasicClient::new(ClientId::new(...))`, followed by `.set_client_secret(ClientSecret::new(...))` and `.set_token_uri(token_url)`.